**If I pick "max" thinking, the model always uses that much, right? How does Boris Cherny see these levels?**

No. In the mental model Boris Cherny described on the Ramp episode of Office Hours, where the discussion centered on Fable, each setting is a ceiling. Test time compute goes from low to medium, to high, to extra high, to max, and he summarized a setting as "This is the maximum amount of thinking the model can use." The model won't always use all of it. Cherny, the creator of Claude Code at Anthropic, places dynamic workflows, where Claude orchestrates a bunch of subagents, as the next level beyond those settings and as another, new form of test time compute.